The Claude Platform IP allowlist (beta) restricts covered requests to an organization's trusted IP ranges, but four offerings lie outside it. It doesn't apply to Claude in Amazon Bedrock, Claude Platform on AWS, Claude Models on Google Cloud, or Claude in Microsoft Foundry. Requests made through any of these aren't checked against the list.